**JA3 and JA4 are not stable identifiers for Anthropic traffic**

JA3 and JA4 are examples of TLS fingerprints. They should not be used to recognize requests that Anthropic sends from its outbound IP ranges, `160.79.104.0/21` and `153.61.208.0/20`, which carry traffic such as tool calls to MCP servers. The fingerprint can shift whenever Anthropic updates software on its side, and such an update can happen at any time. The outbound IP ranges, unlike the fingerprint, don't change without notice.